**`Esc` in agent view**

`Esc` leaves agent view, Claude Code's screen for background sessions, and where it takes you depends on how you arrived. Normally it returns you to your shell. The exception is when you opened agent view by pressing `←` to background a session: then `Esc` returns to that conversation. Agent view is in research preview, so keyboard shortcuts such as this one may change.